Priya maintains a Python service that pulls data from dozens of endpoints at once. Her async client appends results to `self.responses` and increments `self.error_count` as requests finish, and she wants an AI reviewer that remembers concurrency lessons between conversations.

Claude's memory tool (`memory_20250818`) fits. It is a client-side, file-based store under `/memories`, where Claude writes down what it learns. The Claude Cookbook recipe "Memory & context management with Claude Sonnet 4.6" (published May 22, 2025) demonstrates it in Python. In Session 2, a new conversation with the system prompt "You are a code reviewer.", Claude read the notes it had saved while reviewing a threaded scraper. It then fixed an async API client by removing shared mutable state, meaning data on the instance that concurrent tasks modify. The corrected `fetch_all()` returns everything directly:

```python
results = await asyncio.gather(*tasks)
return results
```